**Consolidating findings before Phase 3**

No quote, source or anomaly is to be dropped when separate research files are merged into one record, `waypoints/findings.json`, which follows the schema in `waypoint-schemas.md`. Alongside the merge, Claude is told to deal with any subagent-listed PDFs under the Download_Safety rules and to check coverage, running targeted searches when threat Level 1 or 2 falls short and budget remains. A checkpoint with the user comes before Phase 3. These steps close out the Research phase of asset-comps, a skill in Anthropic's anthropics/life-sciences repository.